**Q: When streaming with strict tools, is it safe to run a tool call as soon as it appears in the final message?**

Its presence in the message is not enough. With structured outputs in the Claude API, which include strict tool use (`strict: true`, holding tool inputs to their schemas), run tool calls only when `stop_reason` is `tool_use`. On a stream, also wait for `message_stop`.

A stream helper's final message can end with a `tool_use` block whose input is incomplete. This matters on Claude Opus 5.6 and Claude Sonnet 5.6, where output that never matches the schema ends with `schema_enforcement_failed` and its calls must not run. Even a successful response can hold fewer tool calls than Claude made.